After a teammate reworked a research agent at a small publishing house, Priya noticed its summaries reading differently. She wants to see the original setup, but every lookup she runs shows only the newest one.

Her request lacks the `version` query parameter of Get Agent, the Claude API's beta Managed Agents endpoint at `GET /v1/agents/{agent_id}`. The parameter is optional and is an int32 number that selects a specific agent version. Omitting it returns the most recent version, which explains what she has been seeing. If specified, it must be at least 1, so `version=0` is not a valid value. To fetch version 1:

```bash
curl "https://api.anthropic.com/v1/agents/$AGENT_ID?version=1" \
    -H 'anthropic-version: 2026-10-21' \
    -H 'anthropic-beta: managed-agents-2026-04-01' \
    -H "Authorization: Bearer $ANTHROPIC_API_KEY"
```

She then repeats the call without `?version=1` and compares the two `system` values.